**I work with Claude Design from Claude Code. What stops working on December 14, 2026?**

Once standalone Claude Design (claude.ai/design) closes on that date, you can't read or change its projects through its MCP server, a `/design-login` sign-in, or `/design-sync`.

`/design-sync` still has a use: it can publish your design system to Claude instead. That requires Claude Code version 2.1.329 or later, running on your own computer, so check your version first. Using `/design` in Claude Code to create new designs as artifacts in Claude isn't affected by the close.